An access token has exactly one proper place in a direct HTTP request to the Claude API, which is after the word `Bearer`:

```
Authorization: Bearer <token>
```

A Developer API key fits in that same position, so this one header handles both credential types. Code may also send a key through a second header that is not required and never takes an access token. That Developer-API-key-only header, a legacy fallback for `Authorization`, is `x-api-key`.